**Q: Several teams now add to our one agent and nobody has written down who's responsible for what. Does the single-agent-loop-kit have a starting document?**

Yes, Anthropic's single-agent-loop-kit provides a template for it. The upkeep step says to settle who owns what by copying this file into your repo:

```
templates/CONTRIBUTING-skills.md
```

You are expected to adapt it to your own repo. In short, the template splits the work between one small central team and the domain teams that contribute skills and tools. The resulting ownership file is one of the items you bring to the check-in at the end of the upkeep step.